**Why is a cache read on Claude Sonnet 5.5 only $0.10 per million tokens? A tenth of $2 would be $0.20.**

Because the multiplier for a prompt cache read isn't the same on every Claude model, and Claude Sonnet 5.5 uses 5% of the base input price: 5% of $2 is $0.10. There are three rates:

- **5%:** Claude Opus 5.6, Claude Opus 5.5, Claude Sonnet 5.6 and Claude Sonnet 5.5
- **2.5%:** Claude Fable 5.2, Claude Mythos 5.2, Claude Fable 5.1 and Claude Mythos 5.1
- **10%:** the general rate, for models not named above

When you estimate caching costs, find the model's rate first and then apply it to that model's base input price.